The `type` option of `toFile()` and `new File()` sets the content type of a file upload in the Anthropic TypeScript SDK. It matters because of how the SDK otherwise picks one. A `File` or a `fetch` `Response` passed directly is sent with whatever content type that object already carries, while an upload with no type at all, such as a stream, goes out as `application/octet-stream`. Setting `type` puts the choice in your hands:

```typescript
await client.files.upload({
  file: new File(["my bytes"], "file.txt", { type: "text/plain" })
});
```